A greenhouse-automation assistant has to do two kinds of work: use its built-in tools in the sandbox, and call irrigation tools on an internal Model Context Protocol (MCP) server. The developer's draft worker registers only the irrigation tools, and a colleague who will port it to Go asks which function names to look for.

In a Claude Managed Agents (beta) self-hosted sandbox, the worker converts the server's tools with an SDK helper and registers them together with the built-in toolset:

| SDK | Converts MCP tools | Built-in toolset |
| --- | --- | --- |
| Go | `mcp.NewBetaTools()` | `agenttoolset.BetaAgentToolset20260401()` |
| TypeScript | `mcpTools()` | `betaAgentToolset20260401()` |
| Python | `async_mcp_tool()` | `beta_agent_toolset_20260401()` |

In Python, both go into the `tools` factory of `EnvironmentWorker`:

```python
mcp_tools = [async_mcp_tool(tool, mcp_session) for tool in listed.tools]
tools = lambda env: [*beta_agent_toolset_20260401(env), *mcp_tools]
```

A worker answers only the tools registered with it.